**Identifying the toolset family of a tool call**

When a tool call in the Claude beta Messages API is for a member of a toolset, the optional `toolset_name` field names the family it belongs to. The value allows letters, digits, underscores and hyphens, with a minimum length of 1 and a maximum of 64:

```
^[a-zA-Z0-9_-]+$
```

Beside it sit `type: "tool_use"`, an `id`, an `input` map, a `name` of one character or more, and an optional `caller`. Together these fields make up `BetaToolUseBlock`.